**Minimal runner Dockerfile**

This Dockerfile is a starting point for a Claude Code self-hosted runner image (public beta, Team and Enterprise plans). It begins from Debian slim, installs basic packages, downloads the `claude` binary for the release given in `CLAUDE_CODE_VERSION`, configures git system-wide, and makes `claude` the entrypoint. Add your repositories' toolchain on top.

```dockerfile
FROM debian:bookworm-slim
ARG CLAUDE_CODE_VERSION
RUN apt-get update && apt-get install -y --no-install-recommends git curl ca-certificates openssh-client jq python3 \
 && rm -rf /var/lib/apt/lists/*
RUN curl -fsSL "https://downloads.claude.ai/claude-code-releases/${CLAUDE_CODE_VERSION:?set with --build-arg CLAUDE_CODE_VERSION}/linux-x64/claude" \
      -o /usr/local/bin/claude && chmod +x /usr/local/bin/claude
RUN git config --system user.name "Claude" \
 && git config --system user.email "noreply@anthropic.com" \
 && git config --system --add safe.directory '*'
ENTRYPOINT ["claude"]
```